**An example of a skill that runs code**

Some custom skills need Claude to execute code as part of the task, and it helps to see one that does. Anthropic's skills repository contains a skill in which Claude fills forms and extracts tables by running code from a `scripts/` folder. The same skill carries instructions plus a pair of reference files reserved for less common tasks. It is listed in the repository under the name `pdf`.